# Anatomy of a cost row in the Claude API's Get Cost By Dimension endpoint

The beta endpoint `GET /v1/organizations/analytics/cost` returns its results as rows in a `data` array. A row answers three questions, and Anthropic's example response shows where each answer sits. The period is given by `starting_at` and `ending_at`, the spending by the `cost` object, and the slice of usage by the `group` object, which holds the row's dimension values.

## The figures

```json
"cost": {
  "amount": "41280.000000",
  "currency": "USD",
  "list_amount": "51600.000000",
  "requests": 128
}
```

The types are mixed. Both `amount` and `list_amount` are quoted decimal strings, whereas `requests` is a plain JSON number.

## The dimensions

The example's `group` object has 24 keys, sorted here by theme:

- Identity: `actor`, `actor_type`, `api_key_id`, `user_profile_id`, `rbac_group_id`
- Place: `organization_id`, `workspace_id`, `claude_project_id`, `product`
- Claude Managed Agents: `agent_id`, `deployment_id`, `environment_id`, `session_id`
- Claude Tag, the Claude product in Slack: `claude_tag_category`, `claude_tag_user_id`, `slack_channel_id`
- Serving and pricing: `model`, `context_window`, `cost_type`, `token_type`, `service_tier`, `speed`, `inference_geo`
- Labels: `tags`

Although the example fills in every key, dimensions such as `model`, `product` and `workspace_id` are null unless they are named in the `group_by[]` parameter.

## The actor

`group.actor` is itself an object. For a user it looks like this:

```json
"actor": {
  "deleted": false,
  "email_address": "user@example.com",
  "name": "Jane Doe",
  "type": "user_actor",
  "user_id": "user_01WxYzAbCdEfGhJkMnPqRsTu"
}
```

The `type` field marks the identity as `"user_actor"`, and `user_id` is a tagged ID that begins with `user_`. The other three fields are `deleted`, `email_address` and `name`.